run1-toml is the name of the first dogfood run of Anthropic's Claude Code Migration Kit, the run in which the kit was first tried on a real codebase. It migrated toml 0.10.2, a package published on PyPI (the Python Package Index) under the MIT license and written by uiri and contributors. The package was analyzed during the run but never vendored, so its code was not copied into the kit's repository.